The notify-templates skill of the StockPilot inventory-agent workshop specifies what Claude's final response should contain after it sends a batch of alerts. The reply is a brief confirmation, such as "✓ 10 alerts sent to ops — see outbox", together with a compact table of SKU, on-hand quantity and days of cover. Claude is told not to echo the full alert text, since that text is already in the outbox file.